A router that sends an ongoing conversation from `claude-fable-5-2` to `claude-opus-5-5` won't see an error. Text and tool calls survive, while later turns run without Claude Fable 5.2's reasoning; expect elevated cost and latency on the first of them. There is no charge for the blocks the API removes. Routing the opposite way loses nothing. The cause is one-way thinking block compatibility: Claude Fable 5.2 reads Claude Opus 5.5's blocks, and Claude Opus 5.5 doesn't read Claude Fable 5.2's.